An analytics team has a low-cost model write SQL reports with planning help from a smarter model, whose output they have capped. They want to know when the plan was cut short, and whether the report-writing model is told that it received only part of one.

Their setup is the Claude API's advisor tool (beta): the executor model does most of the generation and consults an advisor model. The cap is `max_tokens` in the tool definition, covering the advisor's thinking plus text per call:

```json
{"type": "advisor_20260301", "name": "advisor", "model": "claude-opus-5-6", "max_tokens": 1000}
```

Two things happen when the advisor reaches the cap. The result block carries `stop_reason: "max_tokens"`, which the team's code can check and count. A truncation note is also appended to the advice that the executor sees, so the executor is informed of the cut.